**What is Gumloop, and how is it connected to Claude?**

Gumloop is an AI agent platform with a listing on the Claude Marketplace, where it carries the label "Powered by Claude." The listing sums up the product in one line: "Build, share, optimize and control AI agents across your company." Those four verbs describe the scope Gumloop claims for itself. People build agents, share them with colleagues, improve how they perform and keep them under company control. The connection to Claude is the model choice, since teams working in Gumloop can pick Claude as the model their agents use.